**Is `programs` in a Claude API user profile a list of program names?**

In the example response of the Get User Profile endpoint (`GET /v1/user_profiles/{user_profile_id}`), `programs` is an object with two keys, `cyber` and `efs`:

```json
"programs": {
  "cyber": {
    "requirements": null,
    "status": "active",
    "tiers": {
      "a": { "status": "inactive" },
      "b": { "status": "inactive" },
      "c": { "status": "inactive" }
    }
  },
  "efs": null
}
```

The `cyber` entry contains `requirements`, `status` and `tiers`. Its tiers are named `a`, `b` and `c`, and each has a `status` of its own. In this sample `cyber` is `"active"` while all three tiers are `"inactive"`, so the two levels need to be read separately. The `efs` key is shown as null.